Up to 24 hours since last use is how long a JSON schema can stay cached after a Claude request that constrains output to it. Nothing else is cached by the feature, and neither the prompt nor Claude's output is stored. Tools marked `strict: true` (strict tool use) share the grammar pipeline, so this handling extends to them. These terms describe the zero data retention (ZDR) status of structured outputs, which is "qualified" eligibility, with restrictions for Covered Models.